An equity research team that wants to prioritize its attention and position ahead of events needs one view of what is coming for the companies it covers. Earnings dates, conferences, product launches, regulatory decisions and macro events all count as catalysts on such a view. Anthropic's anthropics/financial-services repository on GitHub includes a skill that builds this calendar and keeps it maintained. It is named `catalyst-calendar` and sits inside the equity-research vertical plugin.